An engineer building a translation MCP server marks broken jobs as dead and returns nothing else. Client developers who poll those jobs keep emailing her to ask what happened.

SEP-2663, the MCP Tasks Extension proposal (Final status, created 2026-04-27), specifies what a failed job has to carry. When a task's underlying request encounters a JSON-RPC protocol error during execution, the task moves to the `failed` status. The response to `tasks/get`, the polling method, then has two relevant fields:

- `error` MUST be included and holds the JSON-RPC error.
- `statusMessage` SHOULD be included and gives diagnostic information about the failure.

She stores the JSON-RPC error alongside the task and returns both fields. The `failed` status applies only to JSON-RPC errors, so a tool result with `isError: true` uses `completed` instead. The SEP does not track protocol changes after finalization, which the current specification covers.